No workspace has to be named when fetching Safety Cases with AWS credentials: the request can go without the `anthropic-workspace-id` header. What the calling IAM principal does need is permission for the two AWS STS actions required of every caller, together with the Safety Case actions. Because the Safety Case actions apply across all workspaces, allow them for few principals. This is how access works for the beta Safety Cases API on Claude Platform on AWS, where the Compliance API must also be turned on.